The `speed` setting on a Claude API request turns on fast mode when its value is `"fast"`. Set it on Claude Fable 5.2 or Claude Opus 5.5:

```json
"speed": "fast"
```

Output then arrives at up to 2.5x higher tokens per second, and tokens are billed at twice the standard prices. The 2.5x figure is an upper bound. One side effect matters for long conversations: changing speed partway through misses the prompt cache, so the repeated context is not read from cache on that switch.